**Code review question: a PR sets the model to Sonnet "4.6" written exactly as `claude-sonnet-4.6`. Approve?**

Request a change. The dot is a typo in the model ID, and the Claude API answers it with 404 Not Found (`not_found_error`). The correct ID separates the version digits with a hyphen:

```diff
- "model": "claude-sonnet-4.6"
+ "model": "claude-sonnet-4-6"
```

The slip is easy to make, since the version is written as 4.6 in prose while the ID is `claude-sonnet-4-6`. A 404 is not retryable, so the call would fail every time once merged. Ask the author to copy exact IDs from the models documentation instead of typing them from the product name.